# Routing requests across model families with one schema

An application that sends different jobs to different Claude models needs to know that each target supports structured outputs, the Claude Platform feature that holds JSON responses and strict tool inputs to a JSON Schema. Two checks settle it.

**First check: is the model ID supported?**

| Family | Supported model IDs |
|---|---|
| Fable | `claude-fable-5-2`, `claude-fable-5-1`, `claude-fable-5` |
| Mythos | `claude-mythos-5-2`, `claude-mythos-5-1`, `claude-mythos-5`, `claude-mythos-preview` |
| Opus | `claude-opus-5-6`, `claude-opus-5-5`, `claude-opus-5`, `claude-opus-4-8`, `claude-opus-4-7`, `claude-opus-4-6`, `claude-opus-4-5-20251101` |
| Sonnet | `claude-sonnet-5-6`, `claude-sonnet-5-5`, `claude-sonnet-5`, `claude-sonnet-4-6` |
| Haiku | `claude-haiku-5-5`, `claude-haiku-4-5-20251001` |

Copy the IDs exactly. Two of them end in a date: `claude-opus-4-5-20251101` and `claude-haiku-4-5-20251001`.

**Second check: do the same rules apply to every target?** Support does not mean identical behavior, because some rules and limits differ on Claude 5.5 and earlier models. A router that mixes generations should test its schema against each model it can select, and should not assume that success on `claude-opus-5-6` carries over to `claude-opus-4-6`.

The choice between the two forms of the feature does not widen what a schema may contain. JSON outputs and strict tool use (`strict: true` on a tool) run on the same grammar pipeline and accept the same limited form of standard JSON Schema. Numerical constraints show this: `minimum`, `maximum` and `multipleOf` return a 400 error in a response schema and in a strict tool's schema alike. Most SDK helpers can transform a schema that uses unsupported constraints.